"Set benchmarks for the progress that matters to you" closes the beta Claude Academy course AI Fluency for Scientists. Its reasoning is that new models come out often and their public scores say little about your own work. It provides a repeatable way to measure whether AI is improving at the tasks you care about and to decide in advance what you will do when it is. With your own benchmark, you can tell in minutes whether a new model is better at your work.